# Onboarding memo: credentials for OAuth-protected MCP servers

Welcome to the integrations team. Your first ticket touches the MCP connector, the beta feature that lets a Messages API request call tools on a remote Model Context Protocol (MCP) server with no separate MCP client. Some servers require OAuth authentication, so here is how credentials work.

**Where the credential goes.** Every server is an entry in the request's `mcp_servers` array. The access token goes in that entry's `authorization_token` field:

```json
{
  "mcp_servers": [
    {
      "type": "url",
      "url": "https://example-server.modelcontextprotocol.io/sse",
      "name": "authenticated-server",
      "authorization_token": "YOUR_ACCESS_TOKEN_HERE"
    }
  ]
}
```

**Who gets the token.** We do. Our code has to complete the OAuth flow before it calls the Messages API, and it has to refresh the token as needed.

**How to get one for testing.** The MCP inspector guides you through obtaining a token for testing purposes. With Node.js installed, start it from a terminal:

```bash
npx @modelcontextprotocol/inspector
```

Work through the screen in this order:

1. In the left sidebar, choose **SSE** or **Streamable HTTP** for **Transport type**.
2. Type in the URL of the MCP server.
3. On the right, after **Need to configure authentication?**, click **Open Auth Settings**.
4. Click **Quick OAuth Flow**, then authorize on the OAuth screen.
5. In **OAuth Flow Progress**, follow the steps and keep clicking **Continue** until you reach **Authentication complete**.
6. Copy the `access_token` value.

Notice that two names are involved. The inspector shows the value as `access_token`, and the server definition expects it under `authorization_token`. Replace `YOUR_ACCESS_TOKEN_HERE` in the JSON above with the copied value, and your test requests will carry the credential.